**Self-hosted environments in Claude Code: from first session to production**

A Claude Code cloud session is a session that runs somewhere other than the developer's machine, and by default it executes on Anthropic's infrastructure. A self-hosted environment moves that execution onto infrastructure that an organization operates. The feature is in public beta on Team and Enterprise plans and is off by default.

Two terms describe the setup. An *environment* is a named destination for cloud sessions, created in claude.ai admin settings. A *runner* is a program on a host inside the organization's network that executes sessions, much like a self-hosted CI runner. Each environment groups a set of runners.

The basic setup has four steps, in this order: install Claude Code, create an environment, start a runner, and route a first session to the environment. Routing happens in the session-start UI, where an environment picker lists the organization's environments next to the Anthropic-hosted ones.

Production deployment adds further work. It covers security hardening, network egress configuration, and git credentials, which the runner needs in order to clone from and push to the git host. Anthropic supplies deployment recipes for both Kubernetes and Compose.

Sessions themselves can be adapted to the organization. The customization options are wrapper scripts, lifecycle hooks, on-demand runners, MCP servers, and permissions.

Operators configure a self-hosted environment through CLI flags and environment variables. For example, the runner honors `HTTPS_PROXY` and `NO_PROXY` when traffic must pass through a corporate egress proxy, and sessions inherit those variables from the runner. For monitoring, self-hosted environments provide metrics and a health endpoint.